A newsletter tool for cycling fans needs this week's race results and the full text of rule PDFs at known links. The team maintains a scraper, and pages arrive stuffed with irrelevant text.

Two server tools on Claude Platform cover the work. The web search tool lets Claude search the web for current information, which suits the race results. The web fetch tool gets the full content of web pages and PDF documents at given URLs, which suits the rulebooks.

Both offer dynamic filtering: Claude writes and runs code that filters search results or fetched content before it reaches the context window. To keep the newsletter on trusted cycling sites, the team adds web domain restrictions, lists of allowed or blocked domains that control which sites the two tools can reach.